Priya, a platform engineer at a software firm, runs a LiteLLM server that her developers' Claude Code traffic already passes through. Now the finance team wants Claude in Excel, and she would rather reuse that server than build a second route to the model provider.

The LLM gateway connection path for Claude's Office add-ins (Claude for M365) fits. An LLM gateway is a service that the organization runs between its applications and a model provider. On this path, the add-in's requests route through the gateway (LiteLLM, Portkey, Kong and others) to the provider the organization has chosen, which matches the pattern used by Claude Code. Beyond the requirements shared by every path, such as Microsoft 365 with Entra ID, it needs two items from the IT team: the gateway URL and an API token.